A developer preparing a Linux machine for the Zoom Video SDK should not install system Qt5, because the SDK needs the particular Qt5 libraries shipped inside its own package. This warning, headed "Critical: Use Bundled Qt5, NOT System Qt5", comes from the Qt5 dependencies troubleshooting guide in the Zoom plugin's video-sdk skill. That plugin is partner-built and is kept in the anthropics/knowledge-work-plugins repository on GitHub.